A pharmacist on a drug evaluation team wants to know where each number in a competitor comparison would come from. The Research phase of the asset-comps skill, part of Anthropic's anthropics/life-sciences repository, names six kinds of source and gives each a job.

ChEMBL supplies drug details, mechanism and target information. A trial registry supplies trial design, endpoints and results. FDA documents provide approved drug labels and safety information, reached by a web search on accessdata.fda.gov followed by a fetch. PubMed covers published efficacy and safety data. General web search fills gaps and finds conference data and recent news. Licensed data contributes pipeline and competitor information, but only where the user has it. A label-level safety question from the pharmacist would therefore point to the FDA documents, and a question about a drug's target to ChEMBL.